**How to decide whether to ask for more Claude API output tokens**

A report-writing service that produces long answers from short prompts needs to watch its output tokens per minute (OTPM) limit. These steps gather evidence before you file a request.

1. **Open the history.** Go to the Usage page of the Claude Console at platform.claude.com/spending/api-usage. Along with its token and request charts, the page has two rate limit charts. They help you judge room for growth, spot peak periods, work out which limits to request, and see how caching could improve.

2. **Compare peak with ceiling.** The **Rate Limit - Output Tokens** chart shows two metrics for a given rate limit, such as one model's: the highest output tokens per minute in each hour, and your current OTPM limit. The gap between them is your headroom.

3. **Check the input side too.** The **Rate Limit - Input Tokens** chart has three metrics: the hourly maximum of uncached input tokens per minute, your current input limit, and the cache rate, which is the percentage of input tokens read from the cache.

4. **Sample live responses at a busy hour.** `anthropic-ratelimit-output-tokens-limit` gives the most output tokens allowed in any rate limit period. `anthropic-ratelimit-output-tokens-remaining` gives what is left before rate limiting, rounded to the nearest thousand. `anthropic-ratelimit-output-tokens-reset` is an RFC 3339 timestamp for full replenishment.

5. **File the request.** On the Rate limits page (platform.claude.com/spending/rate-limits), choose **Request tier increase**. That button also serves for a higher monthly spend cap. When the need is urgent, contact Anthropic support at support.claude.com, because support can raise limits as well. Claude Platform on AWS labels its button **Request higher limits** instead.